`AnthropicClient` is the Anthropic C# SDK's client for the Claude API, and `AnthropicClient client = new();` creates one. In a minimal non-beta program, the client sends a `MessageCreateParams` from `Anthropic.Models.Messages` that sets `Model`, `MaxTokens` and `Messages`. The example below asks `claude-opus-5-6` for up to 1024 tokens and prints the result with `Console.WriteLine(message);`.

```csharp
using System;
using Anthropic;
using Anthropic.Models.Messages;

AnthropicClient client = new();

var message = await client.Messages.Create(new MessageCreateParams
{
    Model = "claude-opus-5-6",
    MaxTokens = 1024,
    Messages = [ new UserMessageParam { Content = "Hello, Claude" } ],
});

Console.WriteLine(message);
```